`toolConfigs` is an option of the beta computer toolset in the Anthropic TypeScript SDK. That toolset, `computer_toolset_20260801`, occupies a single entry in a request's `tools[]` array, and passing `toolConfigs: { cache_control: { type: 'ephemeral' } }` sets `cache_control` on that entry. It is separate from `configs`, which turns individual desktop tools off. Below, `MyDesktop` is your subclass of `BetaAbstractComputerToolset20260801`, and `backend` and `confirm` are your own.

```ts
const desktop = new MyDesktop(backend, {
  confirm,
  toolConfigs: { cache_control: { type: 'ephemeral' } },
});
```